**Q: Config file time. What edge and token maximums do I store per Claude model for vision?**

Store two rows. Claude 4.7 and later models form the high-resolution tier: a 2576 px long edge and 4784 visual tokens. All other Claude models form the standard tier: a 1568 px long edge and 1568 visual tokens. Visual tokens are `ceil(width / 28) * ceil(height / 28)`, and an image must satisfy both limits to avoid a resize. A 1920x1080 screenshot (2691 tokens) passes untouched on the high-resolution tier but becomes 1456x819 on the standard tier. Look up the row by the model you actually called, because converting with the wrong tier's limits shifts every coordinate and raises no error.